Jonas, a hobbyist game maker, has been keeping a text file of the artifacts he gave hearts to in Claude and the ones he submitted for others to see. He keeps forgetting to update it.

A Claude data export already records this. It includes his Claude profile and a list of the artifacts he added, or asked to add, to his profile or to Explore. It also includes his hearts. Each heart shows when he gave it, and the artifact's link appears with it if that artifact is still public.

Jonas can request the export by clicking "Export data" in Settings > Privacy on the Claude web app or Claude Desktop. Hearts for artifacts that are no longer public will show the time but no link.